**A repeating task ends one round too early**

Priya, a release engineer, has Claude Code check on a slow deployment repeatedly in an interactive session, using a self-paced `/loop`. Sometimes a later round finishes with no next round scheduled, and she types the command again by hand to get one more look.

The environment variable `CLAUDE_CODE_LOOP_KEEPALIVE` addresses this case. When it is set to `1`, Claude Code runs one extra iteration of an interactive self-paced `/loop` if the second or a later iteration ends with nothing scheduled. The conditions are narrow: the loop is interactive and self-paced, and the first iteration does not count as a trigger.

Priya puts the variable under the `env` key in `~/.claude/settings.json`, where it applies every time `claude` runs:

```json
{
  "env": {
    "CLAUDE_CODE_LOOP_KEEPALIVE": "1"
  }
}
```